**Shipping on a five-point gain with an eval that wobbles by fourteen**

An owner says she would deploy a new prompt for her Claude app if it raised the pass-rate by five points. Her eval has 25 cases at 2 repetitions each, which leaves about ±14 points of noise, so it cannot resolve that gain. She should see those two numbers side by side before iterating, then budget cases and repetitions together, because learning it after several paid rounds is the costly route. The comparison is a noise floor check, done ahead of hill-climbing.